# Three cases: rewriting, replacing or removing the SSH host settings file

Claude Desktop's remote server, the SSH helper on a host, won't start new engines (Claude Code processes) while `/etc/claude-desktop-ssh/settings.json` or a folder above it fails the conditions for setting the host's time limit. The user sees `Couldn't start Claude Code on <host>` with a request to send the details to the IT team so that they can fix the settings file. The file holds a value such as:

```json
{"unattendedLimitMinutes": 60}
```

In every case below, `chown` and `chmod` stay off the existing file, whatever **View details** suggests, since an account with the file open could still write to it.

**Case A: the details fault only the contents.** Write the file again with your own number. Nothing more is needed.

**Case B: the details name a 9p share.** Whenever a file system is named, owner and mode changes are useless. For a 9p share, or where `/` or `/etc` sits on the named file system or shows uid 65534, a new folder is useless too. Follow the details or remove the file.

**Case C: the details mention a symbolic link.** Replace the entire `/etc/claude-desktop-ssh` folder, because some other account may have been able to alter what it holds. The same applies to a mention of an owner, a mode or a file system, a report that the file isn't a regular file, or a file or folder outside `/etc/claude-desktop-ssh` apart from `/` and `/etc`.

Replacement is the final check. It comes after ruling out cases A and B and after ruling out a compromised host, which means that an account other than root owned `/` or `/etc` or could write to it. On a compromised host the repair stops.